# Lab exercise: a local Python workspace for Claude on a Mac

**Goal.** Prepare a macOS laptop to call the Claude API from Python without creating an API key. You need a Claude Console account before starting.

**Why this credential.** Signing in with `ant`, the Claude Platform CLI, is the recommended method for local development, which is the situation in this lab. The recommendation changes when code moves to CI or to a server with an identity provider; those environments should be set up with Workload Identity Federation instead.

**Step 1: install the CLI.** Pick one command. Homebrew is the macOS option, and the script works on macOS, Linux and WSL (Windows Subsystem for Linux).

```bash
brew install anthropics/tap/ant
# or
curl -fsSL https://platform.claude.com/install/ant.sh | sh
```

**Step 2: sign in.**

```bash
ant auth login
```

A browser window opens. If this is your first sign-in, you choose an organization (only when your account belongs to more than one) and after that a workspace.

**Step 3: build the Python project.** Make a folder, create and activate a virtual environment, and add the Anthropic Python SDK, whose package name is `anthropic`.

```bash
mkdir claude-quickstart && cd claude-quickstart
python3 -m venv .venv && source .venv/bin/activate
pip install anthropic
```

**Check your understanding.**

1. Your script will later run in a CI pipeline. Which authentication method applies there? *Workload Identity Federation.*
2. A classmate with a single organization saw no organization choice at first sign-in. Is something wrong? *No; that selection applies only to members of several organizations.*